# Reference Sheet: Charts and Tables in an Initiation Report

The quality checklist of the initiating-coverage skill (equity-research plugin, in Anthropic's repository anthropics/financial-services) specifies which exhibits belong in the DOCX report that opens coverage of a company. DCF below means discounted cash flow, and WACC means weighted average cost of capital.

**Charts with a fixed format**

| Chart | Format |
|---|---|
| Revenue by product | Stacked area |
| Revenue by geography | Stacked bar |
| DCF sensitivity | 2-way heat map with color coding |
| Valuation football field | Horizontal bar chart |

**Tables with a row count**

| Table | Rows |
|---|---|
| Full income statement, 5 years historical plus 5 years projected | 40-50 |
| Full balance sheet | 35-45 |
| Full cash flow statement | 30-40 |
| DCF calculation | 30-40 |
| Revenue by product | 20-30 |
| Revenue by geography | 15-20 |
| Revenue by channel | 10-15 |
| WACC calculation | 8-10 |

The remaining required tables have no row count attached. They are a comparable companies table with a statistical summary (max/75th/median/25th/min), two sensitivity tables, and 2-3 additional financial or competitive tables.

**Labeling**

Figures and tables follow separate rules. A figure carries a caption above it and a source line below it, in these forms:

```
Figure X - [Company] [Descriptive Title]
Source: [Specific sources with dates]
```

Figure numbers run in sequence (Figure 1, 2, 3 and onward) without gaps. A table needs shading on its header row and a source line at its bottom.